**Checklist, please. What has to exist before I write code that bills Claude API calls to a customer's organization?**

**Answer:** The feature is Linked billing, in beta on the Claude API, and it has three prerequisites:

1. **A prepared app.** Your OAuth app needs client authentication, an operator service account (the identity your back end sends requests as), and a default workspace.
2. **A test customer.** This is a second Claude organization of yours that pays Anthropic directly, so you can see which organization pays.
3. **A test user.** This person holds the Admin or Billing role in the test customer's organization and approves the app for it. Until the app is live, their Claude email address must be on its **Test users** list.